**When Claude Code's restricted-model substitution notice appears**

The restricted-model substitution notice is the Claude Code message of the form `Model "claude-opus-4-8" is restricted by your organization's settings. Using claude-sonnet-4-6 instead.` It shows at startup when the restricted model was named by `--model`, by `ANTHROPIC_MODEL`, or by the `model` setting. It can also show in the middle of a session, after an admin uses the claude.ai admin console to disable the model that the session is running on.